`jwks_uri` is the key location that an OpenID Connect issuer's discovery document names, and its host is one of two from which a self-hosted Claude Managed Agents server fetches that issuer's signing keys. The other is the host in the `issuer_url` field of the `auth.issuers` entry. Where the network limits outbound connections, both hosts have to be admitted. The optional `jwks_file` field changes this: given the path of a JSON Web Key Set file, the server reads the signing keys from that file and never contacts the issuer.